**Minimum supported chart for Claude Enterprise MCP tunnels**

The minimum supported chart is the oldest Helm chart version that Anthropic supports for MCP tunnels in Claude Enterprise, and it is 3.0.0. Support extends to every later chart as well. It also covers the images that belong to those releases, such as the proxy image and the tunnel client image. The minimum can be raised, and Anthropic gives notice before doing so.